**`get_sts_web_identity_token`: an example Python token provider**

`get_sts_web_identity_token` is an example function that supplies AWS identity tokens to the Anthropic Python SDK for Workload Identity Federation (WIF) with the Claude API. It builds a `boto3` STS client pinned to `us-east-1`, requests an RS256-signed token for the Anthropic audience with a 300-second duration, and returns the `WebIdentityToken` field of the response.

```python
import boto3


def get_sts_web_identity_token() -> str:
    sts = boto3.client("sts", region_name="us-east-1")
    resp = sts.get_web_identity_token(
        Audience=["https://api.anthropic.com"],
        SigningAlgorithm="RS256",
        DurationSeconds=300,
    )
    return resp["WebIdentityToken"]
```